**Q: The $7,000 Claude Startups figure: how is it calculated?**

It adds two items together. Anthropic's October 6, 2026 announcement says members of Claude Startups, its program for founders building on Claude, can get up to $7,000 in Claude products and credits. The larger part is one year of the Claude Team plan with five Premium seats at $100 per seat per month, billed annually, which comes to $6,000. The remaining $1,000 is a one-time API credit. Because $7,000 is a ceiling, the actual value depends on the number and type of seats a company takes. The credits are also subject to Anthropic's Supplemental Credit Terms.